A bookkeeping agent collects invoices from supplier portals, juggling several tabs and file downloads. Its developer reports that activity back to Claude, sees intermittent rejections, and wants a check to run before each request.

In the browser use tool (`browser_toolset_20260801`), that report is the `browser_state` block, which holds `tabs` and optional `state_changes`. The Claude API returns an `invalid_request_error` when the block does any of the following:

- It sits on an `is_error: true` result, or on a result that doesn't answer a browser member call (a call to one of the toolset's tools).
- It appears more than once in one result.
- Its `tabs` is non-empty without exactly one `active: true` entry.
- It repeats a `tab_id`.
- It has a `tab_opened` whose `tab_id` is missing from `tabs`.
- It holds two state changes for one `download_id`.
- A state change carries a field its `type` doesn't declare.
- A field exceeds its limits.